**Plugins and their six component types**

"Plugin" is the Claude Enterprise Plugins API's name for a package that extends Claude for the members of an organization. Its contents are drawn from six component types: skills, commands, agents, hooks, MCP servers and CLIs. Any combination is allowed, so one plugin might hold a single skill while another pairs a skill with an MCP server. Every plugin sits in a marketplace, which is a container of plugins, and its name is unique within that marketplace. The Plugins API is available only to Claude Enterprise organizations, and not to those with HIPAA readiness enabled.